**How the Claude Messages API reports a refusal**

When a safety classifier declines a request to the Claude Messages API, the call does not fail at the HTTP level. The status is 200, and the message carries `stop_reason: "refusal"`. That field is the one to test. The `content`, `category` and `explanation` fields are the wrong signals for detection: `content` may be empty or may hold partial output, and the other two may be `null` on a real refusal.

Alongside the stop reason comes `stop_details`, an object that describes the refusal. Two of its fields serve different readers. The `explanation` is meant for display, and code should not parse it. The `category` is meant for program logic, and that logic should tolerate values it has never seen. If the refusal matches no named category, both fields are `null`. This `null` is the final answer, and no later value replaces it.

For any stop reason other than `refusal`, `stop_details` itself is `null`. Resumable Messages changes this: with that feature turned on, each response includes `stop_details`, whose `type` repeats the value of `stop_reason`. The mere presence of the object therefore doesn't prove a refusal in that setup.

Some fields appear only under certain conditions:

| Field in `stop_details` | Present when |
| --- | --- |
| `recommended_model` | The request set `fallbacks` |
| `fallback_credit_token` | One of the fallback credit betas is in use |
| `fallback_has_prefill_claim` | One of the fallback credit betas is in use |

`recommended_model` is a hint only. The request as written might not be valid for the model it names.